A ferry operator's developer, preparing for a switch of booking systems, gave Claude a rule keyed to the calendar:

```markdown
If you're doing this before August 2025, use the old API.
After August 2025, use the new API.
```

The rule sits in an Agent Skill, a `SKILL.md` file of instructions that Claude reads when the Skill becomes relevant. Time-sensitive wording of this kind will become wrong, and Skills should not include information that goes out of date.

The recommended rewrite removes the date condition. A "Current method" section states plainly which API to use. Details of the earlier system move under an "Old patterns" heading, which provides historical context without cluttering the main content:

```markdown
## Current method

Use the new booking API.

## Old patterns

<details>
<summary>Legacy booking API (deprecated 2025-08)</summary>

The legacy API is no longer supported.
</details>
```

The date survives only as a label on the legacy block.